**Where an agent's work happens on Amazon Bedrock**

Claude Managed Agents is in beta on Amazon Bedrock, where AWS operates and bills it. Two locations matter for every agent: where the model runs, and where the agent's built-in tools run. Each is chosen through an identifier.

The model's location comes from the agent definition. A new agent needs an inference profile ID as its `model`, such as `us.anthropic.claude-sonnet-5-5` in a US region, and an IAM role, named in `execution_identity`. The inference geo setting of the Claude API is not available on Amazon Bedrock. The prefix of the model ID, such as `us.`, `eu.` or `global.`, determines where the model runs.

The tools' location comes from the session. Tools run in a sandbox, and Amazon Bedrock has no environments API for defining one. A new session's `environment_id` holds the Amazon Resource Name (ARN) of the sandbox. The field is spelled `environmentId` in Java, `environmentID` in PHP, and `EnvironmentID` in C# and Go. There are two kinds of ARN to choose from:

| Tools run | ARN to supply |
| --- | --- |
| In your AWS account | Your AgentCore Runtime, or one of its endpoints |
| On your own machine | Your Amazon Bedrock project's self-hosted environment |

That choice also decides where the agent's materials can be kept. Amazon Bedrock has no Files API, so a new session names files and folders in the sandbox. It has no Skills API and no prebuilt skills either, so each skill is a folder in the sandbox. With AgentCore Runtime, both have a second home: a session can name files and folders in Amazon S3 buckets, and skill folders can be in Amazon S3.